**My Rust tool sends Claude requests for different workspaces with a single key that isn't scoped to any one of them. How does each call say which workspace it's for?**

Set the ID on each request's params. The beta Anthropic Rust SDK has a setter for it:

```rust
let params = params.workspace_id("wrkspc_...");
```

That suits a tool whose workspace changes between calls. The alternative attaches the ID to the client as a default header:

```rust
let client = anthropic::ClientBuilder::from_env()
    .default_header("anthropic-workspace-id", id)
    .build()?;
```

One warning applies to the second option: the Admin API refuses the `anthropic-workspace-id` header, so a client built this way shouldn't be used for Admin API calls. Both options are for keys that aren't scoped to one workspace.